The "Change" option beside Text message codes updates the phone number used for Claude's two-step verification by text message. It is found at claude.ai in a web browser, under Settings > Account in the Two-step verification section. After clicking it, the user enters the new number, clicks "Text me a code," types the six-digit code sent to the new number, and clicks "Confirm." Codes go to the new number from then on. The change should be made while the current number still receives texts, and it is only possible shortly after signing in.